**Switching model IDs without dropping the decline check**

Changing a service from `claude-opus-5` to `claude-sonnet-5-6` doesn't remove the need to handle a safety classifier's decline on the Claude API. The same holds for a move to `claude-opus-5-5`, `claude-opus-5-6`, `claude-sonnet-5-5`, or `claude-haiku-5-5`. It also holds for the three Fable models (`claude-fable-5`, `claude-fable-5-1`, `claude-fable-5-2`) and the three Mythos models (`claude-mythos-5`, `claude-mythos-5-1`, `claude-mythos-5-2`). All twelve support refusal responses, which arrive as a 200 response whose `stop_reason` is `"refusal"`.